The `ant` CLI includes the command `ant beta:sessions connect`, which offers two ways to observe a session in Claude Managed Agents (beta). It can open the same session viewer that the Sessions page of the Claude Console leads to, a viewer available only to Developers and Admins. It can also let you follow the session in your terminal.

```
ant beta:sessions connect
```